`/api/signature` is the sample backend endpoint in the Component View example of the Zoom plugin's `zoom-meeting-sdk-web` skill. The browser code POSTs the meeting number and `role: 0` as JSON, throws when the response is not ok, and otherwise reads `signature` and `sdkKey`, which it later passes to `client.join()`.

```ts
const sigRes = await fetch('/api/signature', {
  method: 'POST',
  headers: { 'Content-Type': 'application/json' },
  body: JSON.stringify({ meetingNumber, role: 0 }),
});

if (!sigRes.ok) throw new Error(`signature_fetch_failed:${sigRes.status}`);

const { signature, sdkKey } = await sigRes.json();
```